**An annotated environment for a Java client of Claude Platform on AWS**

Five variables are enough to let a Java program reach Claude Platform on AWS, the Anthropic-operated route to the Claude Developer Platform with AWS IAM access control and AWS Marketplace billing.

```bash
export AWS_REGION="..."
export ANTHROPIC_AWS_WORKSPACE_ID="..."
export AWS_ACCESS_KEY_ID="..."
export AWS_SECRET_ACCESS_KEY="..."
export AWS_SESSION_TOKEN="..."
```

```java
import com.anthropic.aws.backends.AwsBackend;

AnthropicOkHttpClient.builder().backend(AwsBackend.fromEnv()).build();
```

The dependency is `com.anthropic:anthropic-java-aws`, added beside `anthropic-java` at the same version.

*Lines 1 and 2 say where requests go.* The region fills the placeholder in `https://aws-external-anthropic.{region}.api.aws/v1/...`, and the workspace ID routes each request to a Claude workspace. Clients accept these two values from the environment or from constructor arguments. If either is supplied by neither route, construction throws.

*Lines 3 to 5 say who is calling.* They are AWS credentials, used to sign each request with SigV4 (AWS Signature Version 4) under the service name `aws-external-anthropic`, the same string that opens the host name. These three lines are only one of four possible origins for credentials. In the standard AWS precedence chain, explicit constructor arguments outrank them, and they in turn outrank the shared profile, which outranks an assumed role or instance metadata. A host that should sign with its instance role therefore leaves lines 3 to 5 out, while lines 1 and 2 stay.

*What the listing does not show.* SigV4 is one of two ways to authenticate. Where signing is impractical, as in a browser or a simple script, the client can be given a short-term API key as `api_key`. Such a key is valid for 12 hours at most.